**Q: TRES Finance swap repricing skill: which totals come with the preview?**

In the TRES Finance plugin for Claude Code, `tres-asc845-swap-reprice-skill` tells Claude to show aggregate stats alongside the per-transaction preview of the reprice plan. Inflows are the assets received in a swap, and outflows are the assets surrendered. The stats are:

- Total transactions affected
- Total outflow fiat
- Total inflow fiat (before)
- Total inflow fiat (after)
- Net clearing account residual, before and after
- Count of already manually priced subtransactions being overwritten

The residual is the balance left in the swaps clearing account, and it should go to $0 after repricing. The last figure counts the subtransactions whose existing manual fiat values will be replaced if you approve the plan.